**Q: Running a side-by-side of Claude Fable 5.2 and Sonnet 5.6 with identical requests. Anything hidden that makes it uneven?**

A: Check effort, the parameter that steers how much a model thinks. When a Claude API request omits it, each model falls back to its own default. Claude Fable 5.2 defaults to `high`, and Claude Sonnet 5.6 defaults to `medium`, as do Claude Opus 5.6 and Claude Haiku 5.5. Identical requests with no effort value therefore run at different levels. Set effort explicitly on both if you want them matched. If you add other Claude models to the test, note that a model listed without a default effort value doesn't support the parameter.